In its extraction step, the reg-gap-analysis skill of Anthropic's claude-for-legal privacy-legal plugin lists every substantive requirement of a regulation as a discrete, numbered item with a citation and a category. The skill defines six categories:

- **Notice:** what users must be told (privacy policy content)
- **Rights:** what users can ask for, adjacent to DSARs (data subject access requests)
- **Security:** technical/organizational measures
- **Vendor:** what must flow down to processors
- **Consent:** opt-in/opt-out mechanics
- **Governance:** DPO (data protection officer), impact assessments, record-keeping